While porting a support-ticket agent from TypeScript to Python, Lena finds that two callbacks have no place to go. One ran when a session opened and the other when it closed.

This is a difference between the two versions of the Claude Agent SDK. The `SessionStart` and `SessionEnd` events can be registered as SDK callback hooks in TypeScript. The Python SDK does not offer them as callbacks, because its `HookEvent` type omits both events.

In Python, they are available only as shell command hooks defined in settings files such as `.claude/settings.json`. Lena moves her session logic into shell commands there. Her application sets `setting_sources`, the option that determines which settings files load, so it has to include the source that holds those hooks:

```python
options = ClaudeAgentOptions(
    setting_sources=["project"],  # Loads .claude/settings.json including hooks
)
```